Until its creator shares it, nobody else can see an artifact (a design, deck, document or similar item) made with Claude. Sharing with anyone who has the link is possible on Free, Pro and Max plans. Team and Enterprise plans keep links within the organization by default, and changing that takes an Owner or Primary Owner. The setting they turn on, found in Organization settings > Artifacts, is called External sharing.